**Clearing `Managed settings document could not be parsed` in Claude Code**

`Managed settings document could not be parsed` is cleared by the machine's administrator. The administrator either fixes the named document so it parses as a JSON object or removes the file, profile, or registry value. An empty `managed-settings.json` is treated as `{}` and doesn't block Claude Code from launching. Users who don't administer the machine should ask their administrator, since nothing in a user's own settings files causes this error or clears it.